# Proposal review: checking a draft against the MCP Agents Interest Group charter

A developer has drafted a hypothetical proposal for the Agents Interest Group (Agents IG), the Model Context Protocol (MCP) community group on agent-backed systems. The review below compares four points of the draft with the group's charter.

**Draft point 1: "Standardize how agents plan, store memory, and select a model."**
Remove this. Building or standardizing general-purpose agent frameworks and runtimes is out of scope, and that exclusion covers internal choices about planning, memory, model selection, and orchestration. The Agents IG looks at behavior at MCP interoperability boundaries, not at how a host or server is implemented inside.

**Draft point 2: "Define a new wire format and session handling for agent calls."**
Redirect this. Transport wire formats and session mechanics are owned by the Transports WG (Working Group). The two groups are related, since task polling, multi-round-trip requests, stateless operation, and request association rest on transport and message-flow semantics, but the Agents IG does not own that layer.

**Draft point 3: "As the charter requires, the agent loop runs on the server, and this capability goes in an Agents Extension."**
Correct this. The charter requires neither. It leaves open where inference or agent loops run, and whether a capability belongs in Tasks, an Agents Extension, or existing MCP primitives. The group works these questions out in its discussions, so the draft should argue for its position.

**Draft point 4: "Advance the new protocol surface now and prototype later."**
Reverse the order. Proposed agent protocol surface is evaluated through prototypes and implementation feedback before being advanced. A narrowly scoped proof of concept fits the group's remit when it helps decide between an Agents Extension, an evolution of Tasks, and existing primitives.